**What is the Loopio plugin for Claude, and do I need to be a Loopio customer to use it?**

Yes, you need an active Loopio subscription. Loopio's listing in the Claude Marketplace describes Loopio as an AI-powered platform for responding to RFPs (requests for proposal) and proposals. The plugin links Claude to that platform and, according to the listing, covers two areas. One is your Loopio content Library, which you can securely access and manage from Claude. The other is your Loopio Projects, which you can coordinate and respond to with Claude's help. The listing sums up the plugin as a way to "search approved response content, answer entire RFPs, and manage projects effortlessly."